**My hourly Security posture rule skipped an event that's clearly in the SIEM now. How?**

*The job filters on `created_at` for the past hour. The event's `created_at` falls in a window that already ran.*

The activity probably arrived late. Compliance API Activity Feed activities can do that, and a window on `created_at` has moved past them by the time they land in your security information and event management (SIEM) system.

Unless a rule says otherwise, run it over the time since its last completed run, measured by `stored_at`, the time you stored the activity. A late activity then falls into the run after you stored it. Anthropic's sample Security posture queries leave this time range out, so you need to add it yourself.